A team building a recipe-suggestion app on the Claude API tests a new prompt on Monday and sees its score drop six points against Friday's run. They start rewriting the prompt, but Monday's logs show a burst of network errors that their test script recorded as wrong answers.

This is conflation, the central failure mode of eval harness design. The harness is the code around the model call. Conflation happens whenever a non-model artifact lands in the same column as a genuine model result. Infrastructure errors, truncated responses, broken tools and retry delays are all such artifacts, and mixing them in makes the eval attribute to the model something that belongs to the plumbing. The team should read the harness code, trace what gets written into each result column, and separate those artifacts from real model results before comparing the two prompts.